**Where the code grows and shrinks in a port from the OpenAI Agents SDK**

More wrapper code around every tool, less code in the rest of the app: that is the trade in most migrations from the OpenAI Agents SDK. The extra lines per tool come from writing the schema out by hand where type hints used to be inspected for it. Declared schemas, along with a loop that the developer drives, are how the Claude Agent SDK works.